**Organization settings > Claude Science** shows an admin whether Claude Science (beta) in Claude is available for the organization. Members can use it only once it's available and the admin turns it on. Until then, their work from the standalone Claude Science app stays where it is, but the app can no longer be used to access it. Organizations waiting for access get an email when they can turn it on. In the meantime, members may be able to add their app work if **Allow members to add previous Claude Science app work** is on.